**Q: How do I cap what an nf-core run uses, and how do I find out what my machine actually has?**

The resource management part of the nextflow-development skill's troubleshooting reference (bio-research plugin, Anthropic's knowledge-work-plugins repository) shows both. Limits are set with three flags for CPUs, memory and time. Its example allows 8 CPUs, 32 GB of memory and 24 hours:

```bash
--max_cpus 8 --max_memory '32.GB' --max_time '24.h'
```

To see what is available on the machine, it gives one command per resource, with `nproc` for CPUs, `free -h` for memory and `df -h .` for disk:

```bash
# CPUs
nproc

# Memory
free -h

# Disk
df -h .
```